**Can we get outbound IPs reserved for our company in Claude Tag? I'd like our firewall rule to match only our own Claude traffic.**

No, Anthropic doesn't offer dedicated addresses per organization. The outbound IP addresses that Claude Tag uses in an Anthropic-hosted environment are shared across Anthropic services, so an allowlist entry for them lets in Anthropic's infrastructure as a whole and can't single out your organization's sessions. The scoping happens elsewhere: each credential has an allowed websites setting, which names the hosts that credential may be sent to, and that setting determines which of your systems Claude can call. GitHub works differently. There, the repositories granted to the channel set the scope, though git may still manage to clone ungranted public repositories.